**The tool `type` string and Skill compatibility**

The `type` field of the code execution tool entry selects a version of that tool in the Claude Messages API. Agent Skills require code execution, and every current version fulfills the requirement. `code_execution_20260521` works with Skills, and so do other versions such as `code_execution_20250825`. A Python entry for the first of those looks like this:

```python
tools=[{"type": "code_execution_20260521", "name": "code_execution"}]
```

To use a different version, take the exact `type` value from the code execution tool documentation page.